**Threat table for a token endpoint that accepts agent grants**

Requests carrying workload authorization grants from Claude Managed Agents (beta, by request) have no client authentication, so the verification of the grant itself decides who gets a token. A grant is a short-lived JWT identifying an agent and its organization. The entries below pair several risks with the check that addresses each.

**Forged or downgraded signature.** Verify with the issuer's key selected by `kid`, and require the grant's `alg` to equal that key's `alg`, which is currently `ES256`. Refuse `none` and every HMAC algorithm.

**A JWT of some other kind.** Require the `typ` header to be `oauth-wag+jwt`.

**An organization you never onboarded.** Compare `iss` with your stored customer issuers and accept only an exact match. Each Claude Managed Agents customer has its own issuer URL. Since some other issuers share one URL among many customers and separate them by `tenant`, consider also requiring `tenant` to match.

**A grant meant for another server.** `aud` must be exactly your authorization server's issuer, given as a string or as the sole item of an array.

**A stale or reused grant.** The current time has to fall between `nbf` and `exp`, and the `jti` must be one you haven't accepted before. A server that also checks `iat`, the signing time, should allow a few seconds of clock skew.

**The wrong agent at a trusted customer.** An issuer check alone lets in every agent in that organization. Apply the customer's policy, which can narrow access by `workspace` or `agent_id`. Treat `iss` plus `sub` as the agent's identity, and keep `nickname` out of authorization decisions.

The resource, `aud_tenant` (if used), and scope checks are also required before a token is issued.